# The architecture of the Linear bridge for Claude Managed Agents

The Linear quickstart in Anthropic's `anthropics/claude-quickstarts` repository lets someone @mention a Claude Managed Agent in a Linear issue, or assign the issue to it, and receive the reply as a comment. Its setup guide, `skill.md`, builds the design on webhooks. A webhook is an HTTP POST, with a small JSON body describing an event, that a service sends to a URL you gave it. The URL is registered once and called whenever the event fires, so nothing polls and no connection is held open.

A small server called the bridge sits between the two systems. The guide calls it mandatory "today", because Linear's Agent Platform and Managed Agents share neither a wire format nor credentials. The bridge holds both sets of keys and translates in each direction: a Linear @mention becomes a `user.message`, and a session going idle becomes a Linear comment.

Two webhooks arrive at the bridge. Linear calls `/linear-webhook` on an @mention or assignment, sending `agentSession.id`, `organizationId` and issue context. Anthropic calls `/managed-agents/webhook` when a session goes idle, sending only the session ID. Both are signals with IDs: neither carries a callback URL, and neither carries the agent's output.

Connecting the second webhook to the first would ordinarily require remembering something. The bridge avoids that by writing the route onto the session when it creates it:

```
metadata: {linear_session_id, linear_org_id}
```

When the idle webhook later delivers a bare session ID, the bridge retrieves the session and reads those two keys to learn where to reply. The routing state lives on the session rather than in the bridge, which is what makes the bridge stateless.